**Handing tool output back to Claude and linking it to the call**

Once an application has run the tool Claude asked for, the output goes back in a `user` message and has to point at the call it answers. The link is the unique `id` from Claude's `tool_use` block, copied exactly into `tool_use_id`. A Python dict of output becomes a string through `json.dumps`. The Messages API block that holds these values has type `tool_result`; here `tool_use` is Claude's call and `result` the output dict:

```python
import json

reply = {"role": "user", "content": [
    {"type": "tool_result", "tool_use_id": tool_use.id, "content": json.dumps(result)}
]}
```